Tomás, a backend developer, has Claude Code run its shell commands in the sandbox, the restricted environment that limits what commands can reach. One step of his build could only work outside it. He wanted that step to be a single exception, and he had taken to reminding Claude by hand to return to the sandbox afterward.

Claude Code 2.1.359 (January 5, 2027) improved sandboxing for this case: after a command has to run outside the sandbox, Claude goes back to running the next ones inside it.

The same release added a warning that matters for his long downloads. On exiting, and on pressing ←, Claude Code began warning when a sandboxed command that is still running will lose network access. Tomás can read that warning before he leaves a download halfway through.